The technical lead at a translation bureau has an agent that starts planned jobs. He wants to check which agents such a plan may draw on: temporary ones it defines itself, saved ones, or both.

With Claude Managed Agents, he can read this from the `anthropic_beta_agents` data source in the Anthropic Terraform provider, whose official address is `anthropics/anthropic`. The `workflows` setting says whether the agent can start workflow runs. Its block `items.multiagent.multiagent_20261001.workflows.enabled` has two read-only attributes:

```text
workflows.enabled.inline_agents       (Attributes)
workflows.enabled.predefined_agents   (Attributes List)
```

The first, `inline_agents`, says whether a workflow run's plan can define inline agents, which are not saved. The second, `predefined_agents`, lists the saved agents that a run's plan can use, each resolved to a specific version. Entries in that list carry `id` (String) and `version` (Number).